**Connectors Directory listing for testing file transfers**

A published Connectors Directory listing with approved hosts is required to test file transfers with Claude. File transfers are uploads and downloads between Claude and a tool on a remote MCP server, built on the experimental extension `io.modelcontextprotocol/files`. A developer gets the listing by submitting the connector. The test must use the connector as added from that listing, with an account that has file transfers. If you added the connector by URL, remove it at claude.ai/customize/connectors/yours and add it again from the directory.